Daniel, an associate covering industrials, has two kinds of numbers to fill in on a company profile: today's trading figures and what analysts expect next year. He wonders which provider each should come from. The fsi-strip-profile skill in the investment-banking plugin of Anthropic's anthropics/financial-services repository, which produces strip profiles (company profile slides for pitch books), separates the two. Market data comes from Bloomberg, FactSet or CapIQ, and covers price, shares, market cap, net debt, EV (enterprise value) and ownership. Estimates come from FactSet/CapIQ consensus, and cover NTM (next twelve months) revenue, EBITDA and EPS. Under that split, Daniel can take net debt from any of the three providers, while his forward EBITDA figure comes from the consensus in FactSet or CapIQ.